**Does going async cost anything extra? Trying to decide for a mix of fast and slow tools.**

Usually it costs one more round trip. With async tools on the Claude Messages API, your app answers the call immediately and delivers the real output later, and that later delivery typically takes an additional request and response. For a custom tool that comes back in seconds, the extra exchange isn't worth it, and an ordinary tool result is the simpler design.

The trade flips when a custom tool takes minutes. A test run, a build, or a job on another system would otherwise stop the conversation for the whole duration, and those are the cases that async tools are meant for. Sort your tools by duration: seconds get ordinary results, and minutes get async calls.